Auto mode in Claude Code applies safeguards to higher-risk actions, checking them before they run and blocking the ones flagged as risky. Anthropic attaches a caution to this feature: auto mode relies on classification systems and does not eliminate risk. The safeguards stop only the actions they flag, so the mode is not a guarantee that every risky action is caught.